# Questions administrators ask about model defaults in Claude Code on Amazon Bedrock

**Which primary model do users get if we configure nothing?**
Opus 5.6. In a `us-*` region on the Invoke API, its ID is `us.anthropic.claude-opus-5-6`. Your region can keep Invoke API sessions on an older version.

**Is there anything to check before allowing that default?**
Yes. Claude Opus 5.6 has data retention requirements on Amazon Bedrock, so review them before deployment. If data retention is turned off and Anthropic or AWS hasn't confirmed the account for zero data retention, Amazon Bedrock rejects requests to this model.

**How do we make Sonnet the primary model?**
Put a full Sonnet model ID in `ANTHROPIC_MODEL`:

```bash
export ANTHROPIC_MODEL='us.anthropic.claude-sonnet-4-6'
```

On the Invoke API there is a second route, which is to define `ANTHROPIC_DEFAULT_SONNET_MODEL` and not define `ANTHROPIC_DEFAULT_OPUS_MODEL`. It stops working if allowlist enforcement for the Default model is on.

**Can we change the inference profile prefix without fixing a version?**
`ANTHROPIC_BEDROCK_REGION_PREFIX` exists for that purpose and is used instead of pinning. Under `ANTHROPIC_BEDROCK_REGION_PREFIX=global`, the `opus` alias becomes `global.anthropic.claude-opus-5-6`: the built-in default model carrying the prefix you prefer. A pin behaves differently, because `ANTHROPIC_DEFAULT_OPUS_MODEL='us.anthropic.claude-opus-4-8'` makes `opus` resolve to that ID exactly as written.

**After pinning, can older versions be removed from what users see?**
They can. With model versions pinned through the `ANTHROPIC_DEFAULT_*_MODEL` variables, you can additionally hide older versions from the `/model` picker, where users choose a model.